Seeing across teams and tools to find the work that matters most, automating tasks and orchestrating complex workflows at scale, and having AI that adapts as a company's needs and goals change: Anthropic's customer story lists these three things as what customers can do with one product. That product is Asana AI, which Asana powers with Claude.